**Review comments on a change titled "Disable dynamic workflows"**

*Context:* the team operates self-hosted Claude Managed Agents on Docker Compose. The change proposes switching off dynamic workflows (beta), in which agent-written scripts start many agents as background workflow runs. The author edited `.env` and described the rollout as complete.

**Wrong file.** The switch belongs in the settings file, and `.env` is not the place for it. Add this there and apply the change:

```yaml
workflows:
  enabled: false
```

**Missing preparation.** After this lands, sessions won't start with any agent that still has workflows. Owners of `multiagent_20261001` agents need to disable workflows in the agent's workflow settings beforehand, and scheduled deployments or clients on earlier versions of those agents need to move to the new version.

**No test.** Try creating an agent with the multiagent configuration below. A `400` whose message includes `this server runs no workflows` shows that the feature is off.

```json
{ "type": "multiagent_20261001", "workflows": { "type": "enabled" } }
```

**Open runs overlooked.** They continue until they finish or someone ends them. List them from the directory with `docker-compose.yml`:

```bash
docker compose exec cma-server sh -ec '
  case "$(uname -m)" in x86_64) plat=linux_amd64 ;; aarch64) plat=linux_arm64 ;; esac
  exec "/opt/cma-server/bin/$plat/cma-server" sched -config /etc/cma-server/config.yaml runs'
```

**Rollback claim.** The description says an older release can be started afterward. Turning workflows off prevents a first run. If any run has already happened, a failed one included, releases that predate dynamic workflows can't start on this database. A rollback then requires restoring a backup from before that run, and later changes are lost.